A thinking budget of 4,000 tokens sent with `max_tokens` of 4,000 fails on the older Claude models that accept `budget_tokens`, because the Claude API returns a 400 whenever `budget_tokens` >= `max_tokens`. Shrinking the number does not help on Claude Haiku 5.5, Opus 4.7, Opus 4.8, Opus 5, Opus 5.5, Opus 5.6, Sonnet 5.6 or Fable 5/5.1/5.2, which answer the field itself with a 400. Requests to those models switch to `thinking: {type: "adaptive"}`, and on Claude Haiku 5.5 they use `output_config.effort` alongside it.